**Q: New to this. If I use Claude with Medidata to shortlist sites, what do I give it and what comes back?**

You supply details of the planned study, such as its phase and indication, and the Site Ranking service of the Medidata connector returns sites ranked by predicted enrollment rate. That ranking is meant to inform your site selection strategy, either for a specific planned study or more broadly for a disease area of interest.

The ranked list can also be a starting point. Once you have the predicted sites, you can continue in Claude with deeper analysis of them, for example by asking how the top performers are distributed across countries. Site Ranking requires a subscription to Medidata's Intelligent Trials/Study Feasibility application, with subscription access that matches your queries.